**Can I allowlist an IP address and port?**

*I'd like to put our package mirror's IP and port into Allowed network hosts for Claude for Government. Will that work? Also, is there a size limit?*

An IP address or port isn't a valid entry. **Allowed network hosts**, the list of hosts that tools in Claude Desktop and Claude Code may reach, takes hostnames or wildcard patterns such as `*.example.com`. Matching is done on the name, not on the address that the name resolves to, so enter the mirror's hostname instead.

The list can hold up to 200 entries. Each hostname that the **Add package registries** option inserts counts toward that total, so leave room for them if you use it.